Retrieval, as a consistency technique for Claude, means tying responses to a fixed information set that the application supplies. Anthropic recommends it for tasks that require consistent context and gives chatbots and knowledge bases as examples. An internal IT help assistant illustrates the idea: its prompt carries the company's own entries on resetting a password and connecting to the VPN, and those entries serve as the basis for the replies Claude writes.